**Pre-installed libraries and command-line tools in the code execution sandbox**

The code execution tool in the Claude API provides a sandboxed Python environment with commonly used libraries already installed. They include:

- **Data science:** pandas, numpy, scipy, scikit-learn, statsmodels
- **Visualization:** matplotlib, seaborn
- **Math and computing:** sympy, mpmath
- **Utilities:** tqdm, python-dateutil, pytz, joblib

Beyond Python packages, the container includes command-line tools such as unzip, unrar, 7zip, bc, rg (ripgrep), fd and sqlite.